`ContentBlock::Thinking` and `ContentBlock::Text` are two variants to match on when looping over `message.content`, the blocks of a Claude API reply in the Anthropic Rust SDK (beta). The first has a `thinking` field and the second has a `text` field. A catch-all arm skips any remaining kind of block:

```rust
let message = client.messages().create(params).await?;
for block in &message.content {
    match block {
        ContentBlock::Thinking(block) => println!("Thinking: {}", block.thinking),
        ContentBlock::Text(block) => println!("{}", block.text),
        _ => {}
    }
}
```

When the reply's text is all that matters, `message.text()` returns it without a loop.